**I'm new to this, so sorry if it's obvious. When my agent clicks something using `browser_toolset_20260801`, does that click happen in a browser on Anthropic's servers?**

No, the click happens in your browser. Anthropic does not run the browser actions for its browser use tool, `browser_toolset_20260801`. The tool is a client toolset: your application hosts the browser, and the agent reads and acts inside that browser's viewport. Because Anthropic is not the party running those actions, the browser stays in your own environment. In practice, you need to supply and host the browser in your application in order to use the toolset.